A district curriculum coordinator has a stack of AI-written lessons on her desk and wants to know whether anyone has written down a standard for judging them, and who stands behind it. The `evals` directory of the GitHub repository anthropics/k12-teacher-skills holds such a standard. It contains evaluation rubrics used to benchmark the quality of K-12 classroom materials generated by the repository's skills and of similar artifacts. Those skills are the agent skills included with Claude for Teachers.

Learning Commons and Anthropic developed the rubrics jointly. They describe the work as part of a shared commitment to transparent, field-grounded quality standards for AI in K-12 education. Because the rubrics cover similar artifacts as well as the skills' own output, the coordinator can use them to assess comparable classroom materials.